**Reporting failures as text instead of throwing**

Neither a failed request nor a search without matches makes the `example_search_users` handler throw. This sample from the mcp-builder Node/TypeScript guide (anthropics/skills repository, v1 of `@modelcontextprotocol/sdk`) answers both with a text item in `content`. If no users come back, the text reads "No users found matching '<query>'", with the search string filled in. If an error is raised anywhere in the try block, it is caught and passed to a helper whose result becomes the text, `handleApiError`.

```typescript
catch (error) {
  return { content: [{ type: "text", text: handleApiError(error) }] };
}
```